Farah, a QA engineer, wanted her release-checking helper in Claude Code to start with the bundled `/verify` skill and a team skill already loaded. She listed both in the helper's definition, yet neither showed up in its context.

The `skills` frontmatter field of a custom subagent preloads skill content at startup, and it draws from the same set of skills that Claude can invoke. A skill that sets `disable-model-invocation: true` is outside that set and can't be preloaded. The bundled `/verify` skill is one of these, because Claude can't run it on its own, so Farah should drop it from the list.

Her team skill failed for another reason: her organization's policy had disabled it. When a listed skill is missing or disabled, Claude Code skips it and logs a warning to the debug log, which is where she can confirm the cause.